# A conversation about adopting browser use

Two developers are planning a feature in which Claude operates a web application on a user's behalf.

**Ines:** Why the browser use tool and not the computer use tool?

**Marek:** Our task stays inside webpages and involves acting on them, which is what browser use is chosen for. It is also the pick for pages that build content with JavaScript. Computer use is for jobs that need a whole desktop, and it has only screenshots and coordinates to go on.

**Ines:** Do we have to define each click and read action as a tool?

**Marek:** No. Anthropic defines them as a client toolset. One `browser_toolset_20260801` entry in `tools` supplies 27 member tools, the individual actions like `left_click`, `screenshot`, `navigate`, and `read_page`. Turning on the optional members gives four more.

**Ines:** And the code that handles the calls?

**Marek:** The recommended start is the browser toolset class in the Python or TypeScript SDK, or a partner's integration. The class is in beta. We could also process the tool calls ourselves.

**Ines:** What does Anthropic see and do in this setup?

**Marek:** The tool is client-side, so Anthropic runs none of the browser actions and keeps no page content beyond standard API handling. It is eligible for zero data retention, though restrictions apply to Covered Models.

**Ines:** What is the main risk?

**Marek:** Claude will be working on live pages. We have to treat whatever a page supplies as untrusted input, and remember that the actions Claude takes there can have real effects.